Every inspection performed by a gage after its calibration lapsed falls inside the suspect scope of a nonconformance. That scope usually turns out much larger than people first assume, and the lapse itself ranks among the most common audit findings. Both observations are claims made by the reference for `ncr-writeup`, the skill in Anthropic's Claude for Manufacturing plugin that applies this scoping rule.